Hosted on Azure is one of two hosting options for Claude models in Microsoft Foundry, including deployments used by Claude Desktop on 3P (third-party). It runs inference in an Anthropic-operated service on Azure infrastructure, not in the customer's Azure tenant. Anthropic processes prompts and completions on Azure infrastructure and stores retained content there. Retained content includes content that Anthropic's safety systems flag for Anthropic to review. Operational data is handled differently: when it contains no prompts or completions, it is stored on Anthropic's systems outside Azure. Safety classifier scores, identifiers, and usage and billing data are examples.